**A conversation about trimming context on a threaded agent**

Two engineers are working on a coding agent that uses message threads, the beta Messages API feature (header `message-threads-2026-08-12`) that keeps the conversation on the server between turns.

**Mara:** The sessions are getting long. How do I measure one? Can I pass `thread` to token counting?

**Devin:** That returns a 400 error. Send the full conversation to token counting, together with `system` and `tools`, and leave `thread` out.

**Mara:** Once it's too big, I'd drop old tool results with context editing. We used `clear_tool_uses_20250919` before.

**Devin:** A request with `thread` gets a 400 for that edit. Threads accept one context edit, `clear_thinking_20251015`, and only with `keep: "all"`. Another `keep` value fails, and so does omitting `keep`.

**Mara:** Then compaction. I could trigger it on demand.

**Devin:** Setting the `compaction` parameter next to `thread` is also a 400. The same happens if the messages contain a `compaction` block with a `signature`, which only compaction on demand adds.

**Mara:** Our client always sends the `compact-2026-09-04` header for that feature. Do I strip it?

**Devin:** You can leave it. The header is allowed on a thread.

**Mara:** What is left for us?

**Devin:** Compaction at a token threshold, in a single form. Use the `compact_20260112` edit, give it no `instructions`, and set `pause_after_compaction` to `true`. You have to write that out, because it defaults to `false`, and every other form is rejected with a 400. It works on the Claude API, Claude Platform on AWS, and Claude in Microsoft Foundry.

**Mara:** How will I recognize these rejections in logs?

**Devin:** Look for `context_management` in `error.details.unsupported`. It marks context management or compaction that threads don't support.